**We run Claude on Google-managed Google Cloud and are adding Microsoft Foundry, the option hosted on Anthropic. Will we have to give up any models where Claude decides for itself how long to reason?**

You won't. That feature is adaptive thinking, and Microsoft Foundry (hosted on Anthropic) supports it through the Messages API on exactly the same models as Claude Models on Google Cloud (Google managed).

In the Opus family, that covers Claude Opus 5.6, 5.5, 5, 4.8, 4.7 and 4.6. For Sonnet, you get Claude Sonnet 5.6, 5.5, 5 and 4.6. The list also includes Claude Fable 5.2, 5.1 and 5, Claude Mythos 5.2, 5.1 and 5, and Claude Haiku 5.5. The match holds for the Anthropic-hosted Foundry option only, because Foundry hosted on Azure has a shorter list.